**Tracing Claude requests and agent sessions in an observability platform**

Suppose you want a Claude Managed Agents session, or a request to the Messages API, to show up as a trace in the observability platform your team uses. For spans from the API itself, open the Claude Console and add an OpenTelemetry destination. For spans from the Claude SDK, seven languages are covered: C#, Go, Java, PHP, Python, Ruby, and TypeScript. Both routes belong to OpenTelemetry export, a beta feature available since October 14, 2026.